"Stage 3: Confirmation" is the step in the multi-stage workflow template of Anthropic's plugin-dev command-development skill where a Claude Code slash command shows a summary of all selections and asks for final approval with the AskUserQuestion tool. It offers three options, and if the user chooses Modify, the command asks which specific setting to change.

```markdown
- header: "Confirm"
- question: "Does this configuration look correct?"
- options:
  - Yes (Proceed with setup)
  - No (Start over)
  - Modify (Let me adjust specific settings)
```